**Exposing a callable function from a Kotlin MCP server**

To let an LLM call a function on a Model Context Protocol (MCP) server written in Kotlin, four things are supplied together: the tool's name, a text description, a schema for its inputs, and the code that executes it and produces a `CallToolResult`. The MCP Kotlin SDK (0.16.0 here) collects all four in a single call on the `Server` object, `server.addTool`, with the executing code written as a trailing lambda. Below, `getForecast` is a helper function defined by the weather server.

```kotlin
server.addTool(
    name = "get_forecast",
    description = "Get weather forecast for a location. Note: only US locations are supported by the NWS API.",
    inputSchema = ToolSchema(
        properties = buildJsonObject {
            putJsonObject("latitude") {
                put("type", "number")
                put("description", "Latitude of the location")
            }
            putJsonObject("longitude") {
                put("type", "number")
                put("description", "Longitude of the location")
            }
        },
        required = listOf("latitude", "longitude"),
    ),
) { request ->
    val latitude = request.arguments?.get("latitude")?.jsonPrimitive?.doubleOrNull
    val longitude = request.arguments?.get("longitude")?.jsonPrimitive?.doubleOrNull
    if (latitude == null || longitude == null) {
        return@addTool CallToolResult(
            content = listOf(TextContent("The 'latitude' and 'longitude' parameters are required.")),
            isError = true,
        )
    }

    val forecast = httpClient.getForecast(latitude, longitude)
    CallToolResult(content = forecast.map { TextContent(it) })
}
```